**`max_tokens` on the Claude API**

`max_tokens` is a hard ceiling on the tokens generated in a single response. The model never sees the value you set, so it cannot plan its answer around it. A response that reaches the ceiling is cut off mid-thought and carries `stop_reason="max_tokens"`. This Python SDK call, where `MODEL` holds your model string, caps generation at 4,096 tokens:

```python
r = client.messages.create(
    model=MODEL,
    max_tokens=4096,
    messages=[{"role": "user", "content": "Write a detailed adjudication memo."}],
)
```